The Craft.io MCP (Model Context Protocol) server, which connects Claude to the Craft.io product management platform, includes a set of tools for work items. Its Claude marketplace listing shows these names:

```
create_item
get_item
list_items
delete_item
add_item_comment
bulk_create_items
bulk_update_items
```

Two of these seven carry the `bulk_` prefix: `bulk_create_items` and `bulk_update_items`.